**Search scope in Areta**

The Areta plugin for Claude lets users search memories, which its listing describes as made from conversations captured with a wearable. The search covers two groups: a user's own memories and memories that have been explicitly shared with that user. Supporting transcript excerpts are provided so that the user can check the details.